# Questions and answers: omitted, empty and null settings in the Claude beta Messages API

Leaving a value out has different effects in different parts of Anthropic's beta Messages API.

**What happens if a request omits `thinking`?**
The answer depends on the model. So does the set of accepted `type` values among the four variants of `BetaThinkingConfigParam`, which are enabled, disabled, between-tools and adaptive.

**What does an empty `BetaThinkingBlockBinding` object mean?**
It means every default, since no field in it is required. The object holds the block-binding controls, which decide what follows when a thinking block sent back by the request fails the conversation check.

**What is the default when that check fails?**
The request fails with a 400 error, because `"error"` is the default of `BetaThinkingPrefixMismatchBehavior`. A block in `messages` fails when it comes from a different conversation or when the messages before it have changed since it was created. The alternative, `"drop_block"`, lets the request proceed without the failing blocks, and the model loses sight of that reasoning.

**Is `{}` valid as the output configuration of a system message?**
It is accepted only on a message that carries content. `BetaSystemMessageOutputConfig` is the per-message output configuration on a `role:"system"` input message, and a message with neither content nor `output_config` fields is rejected. Its fields apply per turn, while `format` remains top-level only.

**Does `null` equal `false` for a custom tool's `eager_input_streaming`?**
They differ. The default, `null`, uses the default behavior based on beta headers. An explicit `false` disables streaming for that tool even if the fine-grained-tool-streaming beta is active. A value of `true` streams input parameters as they are generated, with types inferred on the fly and no buffering of the full JSON output.